Checking a proposed allocation of desks against the capacity of a floor is something workplace teams can do with Claude, provided they have Robin's planning permissions. They can also see how the desks in a building are split among floors and departments, save plans that carry alternative options, and use a visual stack-plan panel. The Robin (Workplace) integration for Claude calls this feature stack planning.